**Stopping a Message Batch before it finishes**

Until processing of a Claude Message Batch has ended, its owner can ask for it to be canceled. The request does not necessarily halt all work at once, because requests that are already in progress and cannot be interrupted may still be completed before the cancellation is finalized. In the meantime the batch is in the `canceling` state. The Claude Message Batches API endpoint for this is `POST /v1/messages/batches/{message_batch_id}/cancel`.